**I'm building the operating section of a cash flow statement and always forget an add-back or two. What does Anthropic's financial-statements skill put in there?**

The indirect-method reference format in that skill, from the finance plugin in the knowledge-work-plugins repository, starts with net income (loss). Seven adjustments then reconcile it to net cash from operations: depreciation and amortization, stock-based compensation, amortization of debt issuance costs, deferred income taxes, loss (gain) on disposal of assets, impairment charges and other non-cash items. A second block shows changes in operating assets and liabilities: accounts receivable, inventory, prepaid expenses and other assets, accounts payable, accrued liabilities, deferred revenue and other liabilities. The total line reads "Net Cash Provided by (Used in) Operating Activities".